Managed Agents, the beta Claude Platform feature for defining reusable, versioned agents and running sessions with them, is not eligible for HIPAA. The ineligibility applies to all Managed Agents sub-features. It is a separate item from zero data retention (ZDR): the ZDR status, also "Not eligible", has an exception for self-hosted Managed Agents under Legacy ZDR, while the HIPAA status lists no exception.